After working through a tutorial on giving Claude specialized knowledge, a backend engineer at a logistics firm wants to measure how well the approach performs. She needs to know which tool the tests rely on and where the steps for running them are written.

Her tutorial is "Retrieval Augmented Generation with Claude," found in `capabilities/retrieval_augmented_generation/` of the anthropics/claude-cookbooks repository on GitHub. Retrieval Augmented Generation (RAG) is the method it teaches for enhancing Claude with domain-specific knowledge. The guide's evaluation scripts use Promptfoo and sit in the `evaluation/` directory, separate from the main notebook, `guide.ipynb`.

The guide's top-level README does not spell out the evaluation steps; it points to `evaluation/README.md` for them. From the repository root, the file she should read is:

```
capabilities/retrieval_augmented_generation/evaluation/README.md
```